**Block automatic updates** and `disableAutoUpdates` work as a pair to stop Claude Desktop on macOS and Windows from downloading and installing its own updates, which it does by default. The first is a setting on the Claude for Government Config page. The second is a key set to `true` beside `bootstrapUrl` in each device's configuration profile, written as a string. An agency that distributes updates itself needs both. On Windows, as a `.reg` file:

```text
Windows Registry Editor Version 5.00

[HKEY_LOCAL_MACHINE\SOFTWARE\Policies\Claude]
; substitute the Claude for Government host
"bootstrapUrl"="https://<claude-for-government-host>/gateway-api/user/bootstrap"
"disableDeploymentModeChooser"="true"
"deploymentMode"="3p"
"disableAutoUpdates"="true"
```

The change applies after the app restarts. Undo both to turn automatic updates back on.